**Our Claude agent forces a specific tool on each call, and users often pause for ten minutes or more. What's the right way to avoid losing the prompt cache?**

Buy the 1-hour cache duration. The alternative, keeping the 5-minute cache warm by replaying the last request with `max_tokens: 0`, is closed to you, because a forced tool choice makes the API reject that request. Two other settings trigger the same rejection: structured outputs and `thinking.type: "enabled"`.

Not every kind of thinking is affected. The default adaptive thinking on Claude Fable 5.1 and Claude Fable 5.2 is compatible with `max_tokens: 0`, so a Fable workload that uses none of those three settings can still send keep-alive requests.